A developer who enables dynamic workflows in Claude Managed Agents (beta) without naming any helper agents still gets working runs, because the workflow that the agent writes then defines every agent it uses. Threads, the isolated conversations in which those agents work, are created in the session by the server whenever the workflow calls for them. To let a run also draw on agents that already exist, list those agents in `workflows.predefined_agents`. A run's thread always holds a listed agent or a workflow-defined one.